A welder who has held jobs in both Mexico and Brazil wants to ask Claude about his work history in each country. Belvo MCP, a connector in the Claude marketplace that lets Claude use a person's own financial information, is available for IMSS records in Mexico and INSS records in Brazil. The two abbreviations differ by their middle letters, and each has two tools, which are named functions that the connector offers.

For Mexican IMSS records:

- `imss_list_current_employments`
- `imss_list_employment_records`

For Brazilian INSS records:

- `inss_list_employments`
- `inss_list_owners`

The pairs are not mirror images. Both IMSS names refer to employment, one to current employments and one to employment records, while the INSS pair names employments and owners. The welder adds Belvo as a connector and decides which records to link.